**Q: GitHub account is already linked to Claude. Steps to get a repo into a chat?**

With the account connected, Claude's GitHub integration takes five steps inside the conversation:

1. Select **+** at the lower left of the message box.
2. Choose **Add from GitHub**.
3. Find the repository by searching the ones you have access to, or paste its URL.
4. Select **Add repository**. Claude then places the repository's URL in your message.
5. Send your question.

The URL appearing in your message after step 4 is expected. If **Add from GitHub** is missing at step 2, the GitHub account isn't actually connected, since that menu item appears only after the connection is made.